The `function` keyword is required on any function that a Claude Code mod imports from another of its own files and then passes `$`, the mods API. Declare it in that other file like this:

```javascript
export function loadNotes($) { ... }
```

A hook can then import `loadNotes` and call it with `$`. This works only on Claude Code v2.1.299 or later. If the imported helper is an arrow function instead, validation fails with `a name bound to a function expression, outside the hook's own file`.